# How to interrupt an agent in a Managed Agents session with async tools

This guide is for Claude Managed Agents (beta, header `managed-agents-2026-04-01`). An interrupt is sent as a `user.interrupt` event, and it's the way to end an agent's open scripts.

**When an interrupt is needed.** A `session.error` event often doesn't end everything. Many errors halt the agent and leave its scripts open, so the session goes on reporting `running`. Nothing is wrong with that status. Interrupt the agent if you want the scripts to end.

**Step 1: send the interrupt alone.** Avoid bundling it with a `user.message` event. If the session is at `requires_action`, a request holding both is rejected with status 400. A `user.define_outcome` event sent alongside a message hits the same restriction, and there the fix is to answer the calls before defining the outcome.

**Step 2: expect error results you didn't write.** An interrupt is one occasion on which the server closes a call, and the call then carries an error result. Such results have other origins too: a denied call gets one, as does a built-in or MCP call that fails.

**Step 3: stop your side of the work.** Where a call's work must not go on, halt it in your own code.

**Step 4: send follow-up messages from the right place.** Later `user.message` events should come from your application. The API returns 403 or 400 for a message sent with a credential that Anthropic issued to the agent's environment or restricted to a single session.